Wrong flags and missed flags across various categories, uneven handling of context, and an inability to specialize to educational use cases: these were the shortcomings one K-12 company found in the off-the-shelf third-party systems it had used to flag student messages. Senior Product Manager Keanon O'Keefe described them as the state of affairs before the arrival of the Claude-powered safety moderation layer at MagicSchool.